**`AskUserQuestion` dialogs and auto-continue**

`AskUserQuestion` dialogs, in which Claude Code puts a question to the user, stopped auto-continuing by default in version 2.1.200 (July 3, 2026). After that change, a dialog did not proceed on its own unless the user had asked for that behavior. An idle timeout remained available as an opt-in, turned on through `/config`.